**I thought permission policies were only for built-in tools like `bash`. Does my own `storage_delete` tool get anything similar?**

It does. A custom tool in Claude Managed Agents (beta, header `managed-agents-2026-04-01`) can carry a `permission_policy` too. To have the server check each call to the tool, set the policy to this value:

```json
{"type": "auto"}
```

The field is `permissionPolicy` in the Java and PHP SDKs and `PermissionPolicy` in C# and Go.

The server's check is half of the setup. Claude doesn't execute custom tools. It emits a structured request and your code performs the operation, so your handler for `storage_delete` has to run only the calls that are allowed.